Pointing a Claude for Government connector at a different server URL can bring up a request to enter the connector's headers once more. That prompt is expected, and it dates from release 2026.12.02.1. It comes from the **Connectors** card, and it applies to connectors that use the **Header (shared secret)** option.